The private marketplace is an organization's catalog of company-approved plugins for Claude Cowork, and an admin manages it. Plugins are bundles of skills, and inside a larger company the private marketplace is the recommended channel for sharing one. Some organizations already have a marketplace running, and others have not set one up yet, so whether this channel is open to you depends on what your admin has configured.